Claude Opus 5.5 was named as the destination in two announcements a week apart. On November 23, 2026, Anthropic deprecated Claude Opus 4.5 and recommended migrating to Claude Opus 5.5. On November 30, 2026, it removed fast mode for Claude Opus 4.8 and directed anyone who wanted to continue with fast mode to move to Claude Opus 5.5 and keep `speed: "fast"` in their requests.